**Q: Does the Claude SDK tool runner only work against the Claude API directly, or can I use it through a cloud provider? Is it still beta?**

It works through cloud providers too, and its status is beta on every supported platform. The tool runner is the SDK helper that runs your tools and handles the agentic tool-use loop automatically. It is in beta on these platforms:

- Claude API
- Amazon Bedrock
- Amazon Bedrock (bedrock-runtime)
- Claude Platform on AWS
- Claude Models on Google Cloud (Anthropic managed)
- Claude Models on Google Cloud (Google managed)
- Microsoft Foundry